**Test users** is a list attached to a Linked billing OAuth app on Claude Platform, where Linked billing is a beta feature that lets customers pay for a product's Claude usage through their own Claude organization. The list matters from the moment the app is created, because new apps begin in testing. For as long as the app is not yet live, linking it is limited to the people on this list.